**Most messages in my Compliance API local session export have `provenance: null`. Does null mean the origin is unknown?**

It means the opposite. In local session transcripts (Claude Enterprise), `provenance` describes how a message's content was captured, and `null` marks verified content captured by the Claude API, which is the common case. An object signals an exception through its `type`: `content_unavailable`, `client_asserted` or `synthetic_marker`.

Treat those records as present but unavailable or unverified, not as missing. Marker and client-asserted messages open with a bracketed explanatory `text` block flagged `truncated: true`, such as `[system prompt content not shown]`. Avoid a strict enum in your parser, because clients should tolerate `provenance` types and reasons they don't recognize.